**Q: Our whole team keeps approving the same harmless commands in Claude Code dozens of times a day. Any way to cut down on the prompts?**

Yes. Claude Code mitigates prompt fatigue by letting you allowlist frequently used safe commands, so they stop prompting. An allowlist can be set at three levels: per user, per codebase, or per organization. A command that only you run often suits the user level, while one that everyone on a project runs suits the codebase level. In Manual mode, a Bash command that Claude Code can't fully analyze still prompts even if an allow rule covers part of it. Allowlisting also doesn't shift responsibility: you're still responsible for reviewing proposed code and commands for safety before you approve them.